A thinking block, which holds Claude's reasoning for a turn, has three ties on Claude models with preserved thinking, such as Claude Opus 5.5. The first is the content that preceded it: `system`, `tools` and all earlier messages. The second is the model, since any given model reads the blocks of only some other models. The third is the account, a tie that applies to blocks from some models and not to all of them.